A bike shop owner spent $1,000 on ads and traced $2,000 in sales to them, while each new inquiry now costs her 30% more than before. She wants a clear read on whether the ads are working. The growth-pulse skill in Anthropic's small-business plugin answers with two measures in its campaign return view.

Return on ad spend is green at 3x or better, yellow at 1.5x to 3x, and red below 1.5x. Her 2x return is yellow. The cost-per-lead trend is green when flat or falling, yellow when rising 0% to 25%, and red when rising more than 25%. Her 30% rise is red. Both sets of cutoffs are small-business defaults, and the skill's thresholds file says they should be tuned to the owner's actual targets.